Stopping in-progress sessions and launching fresh ones is the follow-up that a stricter network policy needs in Claude Managed Agents (beta). Picture removing a shared-hosting domain from an agent's allowlist while a long task is underway. That session may go on under the previous limits right up to its end, with the removed domain still reachable. The replacement step applies whenever you tighten the environment, such as after narrowing `allowed_hosts`.